**Rolling a die of any size from one set of instructions**

A request for a d20 needs a random number from 1 to 20, while a standard die needs one from 1 to 6. A single pair of terminal commands covers both cases by leaving the die size as a placeholder, `<sides>`, which the agent fills in from what the user asked for. The PowerShell form is `Get-Random -Minimum 1 -Maximum (<sides> + 1)` and the bash form is `echo $((RANDOM % <sides> + 1))`. These commands are the instructions in the `SKILL.md` body of the example Agent Skill named `roll-dice`.